**I always figured upload size limits were identical on claude.ai and the API. A teammate says they weren't in mid-2024. Who's right?**

Your teammate is. As of the recorded evaluation in the Claude Cookbook guide on retrieval augmented generation, published July 2, 2024, the file size limit was 5MB for uploads through the Claude API and 10MB for uploads on claude.ai. The claude.ai limit was therefore twice the API limit, and a 7MB file would have fit under the claude.ai cap while exceeding the API cap. These are the figures from that July 2024 evaluation, so treat them as tied to that date.